**Why did my interrupt stop all of my agents instead of only the main one?**

*I run a multiagent session in Claude Managed Agents. I assumed a bare interrupt would halt only the primary thread, but everything stopped. Is that a bug?*

That is the intended behavior. In a multiagent session, a `user.interrupt` event with no `session_thread_id` reaches every thread that has not been archived, and the primary thread is one of them. Leaving the field out never means "primary only." This TypeScript call, using the beta sessions API, is the stop-everything form:

```ts
await client.beta.sessions.events.send(sessionId, {
  events: [{ type: 'user.interrupt' }],
});
```

When you want a single thread to halt, pass `session_thread_id` to identify that thread.